After handing setup of the marketing team's Slack channel to a campaign coordinator, an IT administrator wants a quick way to know the handoff worked before closing the ticket.

The coordinator was made a Claude Tag channel manager, a person who configures Claude for the Slack channels assigned to them. The check is to ask her to open the channel's Configure page, which opens on claude.ai from the **Configure** link in any Claude reply. An active manager sees the **Default model** card on the **General** tab, and the repository and access bundle cards on the **Tools and access** tab. Members without the role don't see those cards.

She has to be a member of the channel in Slack. If the cards are missing, the administrator can look at the **Add managers** list on the channel's page, where **Not in effect** means her access level must become **Custom roles**.